**What are my options for actually getting a skill in front of an agent?**

Claude Managed Agents (beta) offers two routes for skills, which are reusable, filesystem-based packages of domain expertise.

The first is attaching them through the `skills` array on the agent definition. In Python:

```python
agent = client.beta.agents.create(
    name="Financial Agent",
    model="claude-opus-5-6",
    system="You are a financial analysis agent.",
    skills=[{"type": "anthropic", "skill_id": "xlsx"}],
)
```

The second is loading them from a GitHub repository mounted on the session through the `github_repository` resource. The repository's root `.claude/skills` directory is scanned at session start, and skills at `.claude/skills/<skill-name>/` are discovered; anything nested deeper is not. With either route, the agent uses a skill automatically when it's relevant to the task.